**Q: Nobody on my team has ever opened a support ticket, so I assume Anthropic's support vendor knows nothing about our organization. Right?**

That assumption doesn't hold for an organization that manages Claude Desktop with the Enterprise Admin Console. Anthropic's support vendor receives an organization record whether or not anyone contacts support, and Anthropic stores those details as well.

The record includes details such as your organization's ID, name, plan, and creation time, along with a count of members and pending invitations. Anthropic first sends it when your organization is created. It sends the record again at some later events; one example is a person accepting an invitation to join.